**How does the Anthropic Terraform provider show which workspaces a telemetry destination applies to?**

Each item returned by the `anthropic_telemetry_destinations` data source has a read-only `workspaces` block that says which of the organization's workspaces the destination covers. The block has three nested attributes: `all`, `exclude` and `include`. They match the three ways that a destination covers a workspace: its `workspaces.type` is `all`, its `include` list has the workspace, or its `exclude` list doesn't have it. The data source's optional `workspace_ids` argument uses the same idea of coverage and returns only the destinations that cover at least one of the listed workspaces (`wrkspc_...`).